**Q: Someone told me the cached-token price dropped much more than regular token prices with Claude Opus 5.5. True?**

That's correct. For usage billed by the token, Anthropic reduced the cost of input and output tokens by 20% with Claude Opus 5.5 and dropped the price of reading a cached token by 60%. A cache read happens when the model rereads context that is already held in cache. Anthropic called the 60% cut significant because cache reads make up the majority of agentic and coding work costs, so the deeper reduction applies to the largest share of that kind of bill.